Token counts for each claude.ai project or project tag value come from reusing a cost request's parameters unchanged. A Claude Enterprise organization with access to project tags, using the beta groupings in the Usage and Cost Analytics API, sends those parameters to the usage endpoint instead. Parsing code has to read a different field, because `cost` is replaced by `usage` in every row. For Go and C#, that means reading `Usage` rather than `Cost`.